**Building a function that picks the `anthropic-beta` value from the resource name. What's the mapping for Claude Managed Agents and the related APIs?**

You need three branches:

| Resource | `anthropic-beta` value |
| --- | --- |
| Agents, environments, sessions, vaults, deployments, deployment runs | `managed-agents-2026-04-01` |
| Memory stores | `agent-memory-2026-07-22` |
| Files API, Skills API | none |

Files and Skills have left beta, so your function can skip the header for them. Make the first two branches exclusive, because a memory store request carrying both values is rejected with a 400. A function like this is only needed for direct HTTP calls. The Anthropic SDK already adds the matching header to the corresponding `client.beta.*` calls, memory stores included.